# Troubleshooting: Claude Code sessions stall or lose work after a self-hosted runner restart

This entry applies to runners in Claude Code self-hosted environments, in public beta on Team and Enterprise plans.

## Sessions take minutes to move, and the `post-session` hook didn't run

**Likely cause:** the stop timeout expired before the runner finished. The stop timeout is how long your process supervisor waits after `SIGTERM` before killing the runner. If it runs out while the runner is waiting for turns, the host kills the runner mid-work, the sessions get no `post-session` hook, and the runner never deregisters. Requeuing by the control plane can then take a few minutes and sometimes longer.

**Fix:** find the startup log line, which at default settings reads `This runner needs up to 80s`, and make the stop timeout at least that long. Set `terminationGracePeriodSeconds` on Kubernetes or `stop_grace_period` on Docker Compose. A Kubernetes manifest that omits the field gets 30 seconds, which can stop the pod too soon.

## A session resumed elsewhere without its unpushed work

**Likely cause:** `--drain-wait-sec` is at its default of `0`. The runner's graceful shutdown, the drain, first waits that many seconds for running turns, then terminates each session's process tree, including any command Claude was still running, and finally runs the `post-session` hook. With no wait, a turn in progress is cut off.

**Fix:** set `--drain-wait-sec` and raise the stop timeout along with it.

## A background service survived the shutdown

**Likely cause:** the termination step leaves alone any process still running after its shell command exited, such as a service that daemonized.

**Fix:** destroy the container or VM, which ends that process.